Pass `mcpMessages()` the `messages` that a Model Context Protocol (MCP) client returns from `getPrompt()`, and it produces the `messages` parameter for `anthropic.beta.messages.create()`. This beta helper of the Anthropic TypeScript SDK can fail: a value that the Claude API doesn't support, for instance a resource link or an unsupported MIME type, makes it throw `UnsupportedMCPValueError`.

```typescript
import { mcpMessages } from "@anthropic-ai/sdk/helpers/beta/mcp";

const { messages } = await mcpClient.getPrompt({ name: "my-prompt" });
const response = await anthropic.beta.messages.create({
  model: "claude-opus-5-6",
  max_tokens: 1024,
  messages: mcpMessages(messages)
});
console.log(response.content);
```